compose-outreach is a skill in the partner-built Common Room plugin, published in Anthropic's knowledge-work-plugins repository on GitHub. It generates personalized outreach messages from Common Room signals, and it enrolls the contact in a sequence when the seller wants to send. Its description lists trigger phrases that include "draft outreach to [person]", "write an email to [name]", "compose a message for [contact]", "enroll [person] in [sequence]", "send this" and "add them to a sequence", along with any other request to draft outreach.